When deciding how much access Claude Tag should have at launch, start by connecting the tools your teams use as read-only. Hold write permission back until there is a place where Claude Tag is meant to make changes, then add it to that team's access bundle alone, and review the decision over time as trust builds. This approach to Claude's tool access in Slack is summed up as granting read broadly and write narrowly.